An indirect edit, in the context of Claude API preserved thinking, is a change to earlier turns, the system prompt or the tool list that the request-building code does not make itself. Three examples are the bytes behind a URL, an MCP tool list that isn't pinned, and a proxy. On models that check replayed `thinking` blocks against the conversation, including Claude Fable 5.2 and Claude Mythos 5.2, these changes count as edits just as direct rewrites do.